While reviewing a change to the Anthropic SDK for Java, Dmitri finds a branch that handles every kind of value the library currently lists and throws an exception on anything else. The author says all known cases are covered, and the tests pass. Dmitri asks himself whether that final throw is acceptable.

It is not, under REVIEW.md in the anthropics/anthropic-sdk-java repository. Among the items to report as Important, as well as functional bugs, is "Code that fails on an enum member, union variant or field this version does not know". The rule names three kinds of unknown: a member of an enum, a variant of a union type, and a field. Covering everything the current SDK version knows does not satisfy it, because the rule is about what happens with values outside that set. Dmitri reports the throw as Important.